**Which parameter governs randomness in generation?**

How random a model's generated output is depends on a parameter, and that parameter is named temperature. The evaluation output in the Claude Cookbook's RAG (Retrieval Augmented Generation) guide, dated July 2, 2024, states this link: both the reference answer and the answer produced by Claude 3 Haiku said that temperature controls randomness in model generation, so the response was graded true.